**What has to be in the README before `/plugin-dev:create-plugin` considers a plugin documented?**

Phase 8 of this workflow, from Anthropic's plugin-dev plugin for building Claude Code plugins, has Claude check the README for five things: an overview, features, installation, prerequisites and usage. Extra content depends on the kind of plugin. A plugin that integrates MCP (Model Context Protocol) servers should have its required environment variables documented. A plugin with hooks, which are event-driven automation, should have an explanation of hook activation. Where the plugin has user settings, configuration templates should be provided. This README check is the first action of Phase 8, Documentation & Next Steps.